`multiagent.subagents.predefined_agents` in an `ant apply` agent file can list a subagent by path. In `agents/lead.md`, the lead Claude API agent references the reviewer's file:

```markdown
---
name: Engineering lead
model: claude-opus-5-6
multiagent:
  type: multiagent_20261001
  subagents:
    type: enabled
    predefined_agents:
      - ./reviewer.md
---

You coordinate engineering work. Delegate code review to the reviewer.
```

A path in this field, or under `multiagent.workflows.predefined_agents`, needs `ant` CLI version 1.40.0 or later.